# Worked example: estimating cost on Claude Mythos 5.2 and Claude Fable 5.2

Suppose a workload uses 10 million input tokens, 2 million output tokens, and 50 million prompt cache read tokens in a month. Only these three items are counted.

| Item | Claude Mythos 5.1 | Claude Mythos 5.2 |
|---|---|---|
| Input | 10 × $10 = $100 | 10 × $8 = $80 |
| Output | 2 × $50 = $100 | 2 × $40 = $80 |
| Cache reads | 50 × $0.25 = $12.50 | 50 × $0.20 = $10 |
| Total (USD) | $212.50 | $170 |

The cache read rates here belong to these two Mythos models; that price differs by model. For input and output, Claude Fable 5.2 also charges $8 and $40 per million tokens, against $10 and $50 on Claude Fable 5.1.

## Why the estimate needs measuring

The table assumes that token counts stay fixed, and two observed behaviors of Claude Fable 5.2 can change them.

First, prompts that ask for less thinking lose their effect. "Answer directly without deliberating" usually works on Claude Fable 5.1, yet Claude Fable 5.2 kept thinking at `medium` effort and above in Anthropic's tests. Take the line out and reduce effort, the parameter that sets thinking depth.

Second, subagents can appear. At higher effort such as `xhigh` and `max` in an agentic coding product, Anthropic observed Claude Fable 5.2 using them to check its own work, unlike Claude Fable 5.1 on identical tasks. They can account for much of what a session costs.

A move from Claude Fable 5.1 to Claude Fable 5.2 therefore includes a new effort sweep across levels on your own evals, new cost and latency baselines, and a review of inherited system prompts, skills, and other instructions.